**Briefing: reported results of Gumroad's use of Claude**

**Subject.** Gumroad is an e-commerce platform for digital creators. Anthropic published a Claude Platform customer case study describing what changed after Gumroad adopted Claude 3.5 Sonnet for coding tasks.

**Headline figures in the case study**
- New features shipped to production increased by 300%.
- Feature deployment became 4x faster.
- Engineers saw a significant reduction in context switching to answer customer support tickets. Context switching here means breaking off engineering work to deal with a ticket. The case study gives no number for this reduction.

**The CEO's own measure.** Gumroad founder and CEO Sahil Lavingia put the gain in terms of commits, the individual code changes recorded in version control: "Quantitatively, the team has increased our shipping pace by 300% — shipping 4 commits in the time it took to ship 1."

**Effects on staff.** Beyond productivity, the case study reports that job satisfaction at Gumroad rose as team members expanded their skills and contributed more directly to product development.

**Overall characterization.** Anthropic's account says Gumroad used Claude so that each person on the team could meaningfully affect the product. It credits that approach with better customer support, quicker feature shipping, and a company-wide "just fix it" culture.

**Attribution.** The shipping-pace statement is Lavingia's report, and the remaining results are claims made in Anthropic's case study about Gumroad.